**How do I get the old Claude Science desktop app off my Linux machine? It's actually WSL, if that matters.**

Under Windows Subsystem for Linux (WSL), run the commands in the Ubuntu terminal; otherwise the steps match any Linux install of the Claude Science desktop app, which has closed now that Claude Science is in Claude. Stop it, then delete the command:

```bash
claude-science stop
rm ~/.local/bin/claude-science
```

If you installed it somewhere else, `command -v claude-science` shows the location. These steps keep your data. To remove the data too, first add your work to Claude at claude.ai/move-claude-science, then delete the `~/.claude-science` folder. Deleting that folder removes projects, artifacts, conversation history, environments and settings. The app is no longer offered for download, so you can't fetch it again to reinstall.